Getting Claude Academy content into an MCP (Model Context Protocol) client other than Claude's own apps or Claude Code starts in a browser. Visiting https://academy.claude.com/mcp displays a ready-to-paste JSON configuration snippet for setting up the client. Such clients can connect because the endpoint is a standard Streamable HTTP server, the same one offered in Claude as the Claude Academy connector.